**Design question: our agent must keep a memory store between sessions, and we buy Claude through AWS or Google Cloud. Which environment type should I plan on?**

Plan on `cloud`, the Claude Managed Agents environment type in which Anthropic runs the container. On both Claude Platform on AWS and Claude Models on Google Cloud (Anthropic managed), `cloud` environments attach memory stores as usual.

The combination to avoid is a `memory_store` resource with a `self_hosted` environment, the type that runs tools on your own infrastructure. On Claude Platform on AWS, such a session is rejected at session create. On Claude Models on Google Cloud (Anthropic managed), memory stores aren't supported for sessions on self-hosted environments. Both platforms do support self-hosting itself, so it remains an option for sessions that have no memory store attached.